Suppose an application sends Claude "My name is Alice." in one request and only "What's my name?" in the next. The second request lacks the earlier turn, so the name is not part of what the model receives. Unless a message thread is in use, every request has to carry the whole conversation so far, both user and assistant turns. This requirement follows from the Claude Messages API being stateless.